`LEAD_SYSTEM`, the lead agent's system prompt in the Claude Cookbook multi-agent latency notebook (Python), tells the lead to decompose the task and delegate its independent parts. It spawns up to `MAX_HELPERS` helpers with `create_subagents`, collects their reports with `wait_for_message`, redirects them with `send_message`, and checks what comes back. It finishes with a short final answer that states the answer on its first line. The companion `HELPER_SYSTEM` prompt asks helpers to give the answer first and then the key evidence.